**`tools` in the returned agent object (Amazon Bedrock)**

`tools`, as returned in the agent object by Claude Managed Agents on Amazon Bedrock (beta), lists the agent's tool configurations with every default filled in. Within the memory toolset (`memory_toolset_20261030`), the `configs` array of per-tool overrides contains the entries that the request sent, in the request's order. It is empty if the request sent none.